`initial_events=[]` on a Claude Managed Agents session create call does the same thing as omitting the field. The session is registered in `idle`, the agent starts no work, and the sandbox is provisioned when the session first needs it. Only a non-empty array starts the agent loop at creation. This Python SDK call therefore produces an idle session:

```python
session = client.beta.sessions.create(
    agent=AGENT_ID,
    environment_id=ENVIRONMENT_ID,
    initial_events=[],
)
```